Faster file saving to SharePoint and OneDrive is a change that Anthropic announced in the Claude changelog, under the title "Claude now saves files to SharePoint and OneDrive faster". When Claude saves to either service, the Claude app can now supply the file's contents. Claude therefore doesn't have to write all of the contents out itself, and the save finishes sooner.